**Q: We've got a GitHub webhook tied to our organization's marketplace, and I'm curious when it was added and whether anyone took it off. Can the Claude Compliance API help me line that up with GitHub?**

It can, through two activity types in `GET /v1/compliance/activities`. `marketplace_webhook_provisioned` records that an admin provisioned a GitHub push webhook for a marketplace. `marketplace_webhook_deleted` records that an admin removed the marketplace's GitHub push webhook. Both identify the marketplace by `marketplace_id`.

To match against GitHub, use `github_webhook_id` on the provisioned activity. It is the numeric webhook ID that GitHub assigned and its hooks API returned. The field is optional and nullable, so it may not be there. The deleted activity has no `github_webhook_id` field, so pair it with the provisioning by `marketplace_id`.